Zoom Video SDK session authentication is token-based and server-generated, according to the Android Video SDK skill in the Zoom plugin for Claude. The backend uses the Video SDK Key/Secret to create a short-lived token, and the Android app joins a session with that token. The skill's instruction on where this work belongs reads: "Keep token generation and key/secret handling server-side only."